An on-call engineer at a ticketing startup has a terminal open, a key ID pasted from a teammate's message, and no wish to write a program. She wants one command that tells her about that key.

A single curl call to the Admin API's Retrieve API Key endpoint does it. She puts the key's ID in `API_KEY_ID` and an Admin API key in `ANTHROPIC_API_KEY`, then runs:

```bash
curl https://api.anthropic.com/v1/organizations/api_keys/$API_KEY_ID \
    -H 'anthropic-version: 2026-10-21' \
    -H "Authorization: Bearer $ANTHROPIC_API_KEY"
```

The two variables play different roles. The first names the key being looked up and goes in the path. The second authenticates the request as a Bearer token in the `Authorization` header, and it must be an Admin API key because the endpoint requires one. The reply is JSON describing the key, without its secret value.